**Beginner question: my UI has a pane for each of three subagents, and I'd like text to appear as each one writes it. Can Claude Managed Agents do that?**

Yes, with one stream connection per subagent. In Claude Managed Agents (beta), each subagent works in a session thread whose stream lives at `/v1/sessions/{session_id}/threads/{thread_id}/stream`. That endpoint takes the same `event_deltas[]` parameter as the session-level stream, which lets you preview text while the model is generating it.

The catch is scope. Any connection previews only the thread it's reading, and a child thread's previews never show up on the session-level stream. For three live panes, open each of the three thread streams with `event_deltas[]`; setting it on the session stream alone won't fill them.